"I'll grab a copy once everything is green," says a developer on a veterinary clinic's scheduling assistant. She wants Claude's safety records kept in the clinic's own Amazon S3 bucket and plans to archive the infrastructure file afterward.

She needs to reverse that order. She is setting up customer-owned storage in Enterprise Frontier Safeguards (EFS), a beta offering on Claude Platform that keeps a workspace's Sealed Safety Data in a bucket in the customer's cloud account. The setup file and its commands appear at the **Create in AWS** step of the **Connect storage** dialog in the Claude Console. Once **Test setup**, the dialog's check of the finished setup, passes, the Console no longer shows them.

She opens the dialog, enters the bucket's details, stops at **Create in AWS**, and saves both the file and the commands before running anything.